**Is `statusMessage` on an MCP task only for errors? And is it okay to show it in my UI?**

It can accompany any status, and showing it is allowed. In the `Task` object of the MCP Tasks extension, defined in SEP-2663 (created 2026-04-27), `statusMessage` is an optional string describing the current state. The non-normative examples are progress descriptions for `working`, the work that is blocked for `input_required`, reasons for `cancelled`, summaries for `completed`, and extra information such as error details for `failed`.

The message MAY be exposed to the end user or to the model, which server authors should keep in mind when writing it. Clients should expect that it can be absent. SEP-2663 is a historical record, and the current MCP specification is authoritative.